**Shorter transcripts offset the cost of advice**

Fewer tool calls and a shorter conversation are the condition under which consulting a stronger model makes a Claude coding agent smarter at similar cost. Timing is what produces that gain. Have the executor model read a few files and then ask for guidance early. If the task is difficult, have it ask again at the end, when written files and test outputs are there to be reviewed. Both consultations go through the beta advisor tool, type `advisor_20260301`.